Two of three boxes are filled in on Yuki's screen. She is enabling Canvas in Claude for Education under Organization settings > Connectors, and she has been searching the Canvas developer keys page for the last value, the **Deployment ID**, without luck.

She is on the page for the Client ID. For the Claude LTI, the LTI 1.3 integration that connects Claude for Education to Canvas LMS, the Deployment ID sits with the installed app. The path in Canvas is:

Admin -> Settings -> Apps -> View App Configurations -> Claude LTI Settings Button -> Deployment ID

Yuki follows that path, copies the value into the settings modal next to the Canvas Domain and Client ID, and clicks "Save Changes." The integration should now show as enabled.